**Briefing: the webhook ingress in the Zoom plugin's chaining example**

In the reference architecture of the Zoom plugin's REST + webhooks guide, part of Anthropic's knowledge-work-plugins repository, the webhook ingress is the first stop for events that Zoom sends. Its jobs are signature verification and URL validation. After it come a queue, event processors, and state projection with downstream notifications. The guide's Express example implements both ingress jobs with HMAC-SHA256 and the secret in `ZOOM_WEBHOOK_SECRET`.

*URL validation comes first.* When the event is `endpoint.url_validation`, the handler answers before any signature check. It reads `payload.plainToken`, computes that token's HMAC-SHA256 hex digest as `encryptedToken`, and replies with the JSON object `{ plainToken, encryptedToken }`.

*Every other event must pass the signature check.* The signed message joins `v0`, the timestamp header and the raw body with colons:

```js
function verifySignature(req) {
  const ts = req.headers['x-zm-request-timestamp'];
  const sig = req.headers['x-zm-signature'];
  const msg = `v0:${ts}:${req.rawBody || ''}`;
  const expected = `v0=${crypto.createHmac('sha256', process.env.ZOOM_WEBHOOK_SECRET).update(msg).digest('hex')}`;
  return sig === expected;
}
```

The digest is prefixed with `v0=` and compared to `x-zm-signature`. A request that fails the comparison receives 401 `invalid_signature`.

*The raw body has to be kept.* Since the signature covers the raw request body, the example saves that body while Express parses the JSON, through the parser's `verify` callback:

```js
app.use(express.json({
  verify: (req, _res, buf) => {
    req.rawBody = buf.toString('utf8');
  },
}));
```